**What does each item in a Plugin's installation settings list look like, and what do the two timestamps mean?**

Every object that List Plugin Installation Settings returns (Plugins API, Claude Enterprise only) has six fields: `type`, always `plugin_installation_setting`; `plugin_id`, the Plugin's ID; `installation_preference`, the setting held; `target`, whose setting it is; `created_at`; and `updated_at`. The `created_at` value marks when the target was first given a setting for this Plugin, while `updated_at` marks when its setting last changed. Both are date-time strings.

```json
{
  "created_at": "2026-03-14T09:26:53.589793Z",
  "installation_preference": "auto_install",
  "plugin_id": "plugin_01JyHfbRkZvD1gW7oTqXc3Ne",
  "target": {"type": "organization"},
  "type": "plugin_installation_setting",
  "updated_at": "2026-03-14T09:26:53.589793Z"
}
```